**Claude for Desktop as a test host for MCP servers**

Claude for Desktop is an existing Model Context Protocol (MCP) host, an application that connects to MCP servers, and it can be used to test a newly built server such as the Ruby weather example. The app must be installed first, and the latest version is available at https://claude.ai/download. Anyone who already has Claude for Desktop should make sure it is updated to the latest version before testing.